A graduate teaching assistant preparing a lecture on AI coding tools keeps getting the same question from students: when a task is far too large for one assistant, who decides how to divide it, and who checks the pieces?

Claude Code's dynamic workflows, announced by Anthropic on May 28, 2026 as a research preview on Max, Team, and Enterprise plans, give her a concrete case. Claude writes its own orchestration script, meaning the code that coordinates the job. It then fans the work out to subagents, the additional agents that take on parts of the job, and runs tens to hundreds of them in parallel within a single session. According to Anthropic, Claude checks the results before anything reaches the user. Her answer to the students is that Claude handles both the dividing and the checking.